An analyst at a property management firm, Hannah receives inspection photos and PDF reports all week. She retypes their contents as plain text before sending them to Claude through her firm's Amazon Bedrock setup, and she wonders where to learn about handling such files directly.

She should look at the "Features of Claude" part of the Claude Academy course "Claude with Amazon Bedrock". It has six lessons: extended thinking, image support, PDF support, citations, prompt caching and the rules of prompt caching. The image support and PDF support lessons deal with the two kinds of files on her desk.

Hannah can also point her firm's developer to the two caching lessons, one on prompt caching and one on its rules. A quiz on features of Claude closes the part.